**Memo to the platform team: where we can adopt Claude task budgets**

Several teams have asked whether their workloads qualify for task budgets. This memo gives the criteria.

*The feature.* A developer tells Claude how many tokens it has for an entire agentic loop, counting thinking, tool calls, tool results and output. Claude gets a running countdown and uses it to prioritize and to finish gracefully. Treat the number as advisory.

*Workloads that fit.* The best candidates are agentic workflows in which Claude makes multiple tool calls and decisions before it finalizes output and waits for the next human response. Consider a budget if any of these is true:

- The task is long-horizon and Claude should regulate its own token spend.
- You have a predictable cost or latency ceiling per task.
- You would rather receive summarized findings or a progress report near the limit than a cutoff mid-action.

*Status and platforms.* Task budgets are in beta everywhere they are offered: the Claude API, Microsoft Foundry, Claude Platform on AWS, and Claude Models on Google Cloud, whether Google managed or Anthropic managed. Requests need the beta header `task-budgets-2026-03-13`.

*Supported models.*

| Family | Model IDs |
|---|---|
| Fable | `claude-fable-5-2`, `claude-fable-5-1`, `claude-fable-5` |
| Mythos | `claude-mythos-5-2`, `claude-mythos-5-1`, `claude-mythos-5`, `claude-mythos-preview` |
| Opus | `claude-opus-5-6`, `claude-opus-5-5`, `claude-opus-5`, `claude-opus-4-8`, `claude-opus-4-7` |
| Sonnet | `claude-sonnet-5-6`, `claude-sonnet-5-5` |
| Haiku | `claude-haiku-5-5` |

Check your model ID against the table before planning the change.